`quickdesign init` bootstraps the QuickDesign CLI (@quickdesign/cli) in three steps, each of which can be skipped independently. The doctor step checks for `ffmpeg` and `ffprobe`, which multi-segment video pipelines need; if they are missing it warns and prints install hints, but it never blocks. The skill step copies the bundled Claude Code skill into `~/.claude/skills/quickdesign/` and refuses to overwrite existing files unless `--force` is given. The auth step logs in through a browser handshake, falling back to terminal paste.